**Is there a limit on where the code that redeems a fallback credit token can run?**

*I'm planning to have a script inside a sandbox call Claude and handle refusals itself. The sandbox has limited networking.*

There is, and your plan runs into it. Fallback credit is the beta (`fallback-credit-2026-07-01`) in which a refusal's token saves you from paying to cache the conversation again on another model. When code in a sandbox with limited networking sends the retry, the token can't be redeemed, and the API returns a 400 `invalid_request_error`:

```text
fallback_credit_token: cannot be redeemed from a sandbox with restricted network access; retry without it
```

Have the script handle this error by sending the retry again with no token.